Grace manages software access at a consulting firm on a Claude Enterprise plan. A team lead reports that a program from Anthropic isn't working for his people. In Organization settings, she finds the custom role labeled "Grant withheld," and the Grants page reads "Action required." Her first impulse is to delete the role and rebuild it.

Those labels point to the grant's requirements. A grant is a program Anthropic has issued to the organization, and either label means it isn't in effect for a role or is on hold. Grace should open Organization settings > Grants, where the grant's section lists its requirements, such as data retention or a member cap depending on the grant. She then fixes whichever ones aren't met. If she finds nothing to fix, the next step is to contact the firm's Anthropic account team.